# Design note: identity provider claims across a Claude apps gateway session

Claims from the identity provider (IdP) matter at three points in a gateway session, and each has its own failure.

**At the callback, groups can decide admission.** A developer outside every group in `oidc.allowed_groups` is refused with the reason `user is not a member of an allowed group`, and adding them to one of those groups fixes it. The developer sees "Sign-in could not be completed" at `/oauth/callback` and `Sign-in was denied in the browser.` in the terminal. Operators find the reason for any such refusal in the `session.mint` audit event, or after `token exchange failed` in the gateway log.

**On every request, groups add header size.** The session token travels in the `Authorization` header and lists the developer's IdP groups. For someone in many groups, the headers can add up to more than the gateway accepts. Sign-in succeeds, and then each request from that session fails with a `431` error.

**At renewal, the gateway needs the claims again.** When the IdP honors the refresh token without returning an id_token, the gateway turns to the IdP's userinfo endpoint. If the refreshed access token is rejected there, the log reads:

```text
refresh failed request_id=<id>: invalid_token (…) (at userinfo_no_id_token, …)
```

Gateway versions before v2.1.260 omit the `(at …)` part. The gateway's answer is `temporarily_unavailable`, so Claude Code keeps the refresh token yet cannot renew the session. Developers see `Cloud gateway session expired` each time `session.ttl_hours` elapses.